**`ant beta:agents create` and `ant apply` don't share agents**

`ant beta:agents create` makes a Claude API agent that `ant apply` (`ant` CLI 1.30.0 or later) cannot take over, and the same holds for agents built in the Claude Console. `ant apply` manages only the resources recorded in its lockfile, `claude-lock.json`, and has no way to adopt others. Applying a file that describes such an agent yields a second agent. For resources built in the Console, a download made with **Export as code** comes with its own `claude-lock.json`, so applying it updates the originals.